An engineer testing a back-office assistant for a bicycle retailer types, "How did accessories sell last week?" He wants to know which data calls should come first. For the merchant agent in Anthropic's anthropics/commerce-agents repository, the `performance-insights` skill fixes the order. The agent is to start with `get_business_snapshot` for the period asked about. That tool returns the headline figures, the prior period (`compare_to` and the change percentages) and the alert counts, and every later figure is read against those alert counts. The agent then uses `query_metrics`, which gives one metric over time and is narrowed to a segment when the question is about part of the operation. Because the engineer asked about accessories, he should expect the snapshot first, followed by a sales series narrowed to that segment.